**Finding when a Bundle was attached and how the attachment is identified**

After a Bundle has been attached to a Slack channel or workspace with the Anthropic Terraform provider, two pieces of information can be read but not set. One is the time of attachment. The other is an opaque identifier for the attachment, known as the Bundle Target, recognizable by its `btgt_` prefix. Both are String values, and they appear as the read-only attributes `created_at` and `id` respectively on the `anthropic_beta_claude_tag_bundle_target` resource.